**I'm new to quality work and I keep staring at the "prevent recurrence" box. What kind of thing actually goes in there?**

That box is D7 of the 8D, the eight-discipline problem-solving report. The 8D reference in the root-cause-capa skill of Claude for Manufacturing describes D7 as "the change that means the mechanism cannot reach a part again." The mechanism is the way the failure came about, such as over-hard material or an uncontrolled drawing.

The reference gives three examples. The first is incoming hardness verification on the material involved. The second is a controlled-print process, which fits a case where two revisions were in circulation and the shop copy was uncontrolled. The third is a calibration alarm that actually fires, which fits a case where calibration lapsed and nothing flagged it.